**Reading the output of an async tools client in Claude Managed Agents**

Claude Managed Agents (beta, header `managed-agents-2026-04-01`) supports async tools, which let a client keep messaging an agent while a custom tool call is still open. The Python tutorial client for this feature asks a release agent on `claude-opus-5-6` to deploy `main` to staging, runs the `deploy` tool in a background thread, and requests a release note while the tool works.

Everything the program prints comes from two branches of its event loop:

```python
case "agent.message":
    for block in event.content:
        if block.type == "text":
            print(block.text)
case "session.status_idle":
    # At requires_action, a call waits on you, so keep reading
    if event.stop_reason.type != "requires_action":
        print(f"Session idle: {event.stop_reason.type}")
        break
```

The first branch writes out the text of each agent message. With the `claude-opus-5-6` release agent, those messages usually hold the draft note and the deploy's outcome. Neither the phrasing nor the sequence is fixed, so two runs can look different.

The second branch produces the final line. A stop reason says why the session went idle, and when a `session.status_idle` event carries `end_turn`, the program prints this and leaves the loop:

```text
Session idle: end_turn
```

That line is the signal that the turn is over.

The condition excludes only `requires_action`, the stop reason that means a call waits on you. Any other value is printed and ends the loop just as `end_turn` does, so the closing line can name a different reason. For that case, Anthropic's documentation on how a thread goes idle after a stop is the place to look.